**Compliance review notices stay fixed once sent**

A compliance review notice, the `BetaComplianceReviewNotice` object in the beta Compliance part of the Claude API, doesn't change after Anthropic sends it. The notice is Anthropic's message to an organization about its review cases or about the organization overall, for example a warning or a question. Because it stays as it was sent, reading the same notice again with `GET /v1/compliance/review/notices/{notice_id}` won't show an edited version.